# From evidence to finding: the analytical core of the employment-legal investigation memo

The internal-investigation skill in Anthropic's employment-legal plugin (part of the claude-for-legal repository) supplies a memo template that Claude is told to fill from the investigation log, the numbered record of interviews, documents and notes. Three parts of that template carry the reasoning.

Factual Findings is arranged by issue, so that each allegation gets its own treatment. The template rejects both a witness-by-witness arrangement and a purely chronological one. Within each issue, Claude is to cite log entry IDs inline in brackets and to quote documentary evidence where it is significant. On disagreement between accounts the instruction is explicit: "present the conflict directly — do not smooth it over."

Credibility Assessment stands alone, apart from the findings narrative, and it is selective. A witness appears there only if credibility is determinative, which the template defines as a case "where the finding on an issue depends on which account is credited." Each such witness is examined on four factors:

- **Internal consistency:** consistent or inconsistent, with specifics.
- **Corroboration:** documentary or other evidence that supports or undermines the account.
- **Motive:** any reason to credit or discount it.
- **Demeanor:** the attorney's observations from in-person interviews, left blank if not applicable or not observed.

The entry closes with Credit, Do not credit or Partially credit, together with the basis.

Conclusions then reduces the analysis to a table with one row per issue. Each row gives a finding of Sustained, Not Sustained or Inconclusive and a basis of one sentence. Below the table the memo states its standard of proof: "Findings are based on a preponderance of the evidence standard."